**Choosing which plugin servers may connect**

Employees at an engineering firm install plugins freely, and some plugins bring their own tool servers. The administrator wants only a short, chosen set of those servers to connect.

Claude Desktop v2.2553.0 (2026-09-17) added `allowedPluginMcpServers` for third-party (3P) deployments. When it is set, Cowork, Chat and Code sessions connect only the plugin MCP (Model Context Protocol) servers whose URL matches an entry. Servers in `managedMcpServers` and those from organization plugins connect in addition, and the restriction holds even when `managedMcpServers` is empty. An empty list allows none:

```json
"allowedPluginMcpServers": []
```

Setting the key has a second effect that he should plan for: the app stops starting plugin MCP servers on the device, except for organization plugins.